Marta, an administrator at a design studio, opened her notes and realized she no longer remembered which labels were attached to one of her organization's projects. She wanted to see the current set before touching anything.

The Claude API's beta organization endpoints include an operation for this, called Get Project Tags. It retrieves a project's tags. The call is a GET request, and the project is identified in the path by `claude_project_id`:

```
GET /v1/organizations/apps/projects/{claude_project_id}/tags
```

Marta puts her project's ID in place of `{claude_project_id}` and sends the request. The method matters here, because the same path also accepts POST, which is a different operation named Update Project Tags that sets or removes tags. For reading what a project has, GET is the one she needs.